**The thing our policy server objected to in Cowork is in a spreadsheet I attached. Can I just reword my message?**

Rewording won't remove it, since an edit in Cowork resends the attached files. When your Claude Enterprise organization's AI security server denies a request through Inference hooks, the denied content has to leave what Cowork sends next. For content in a file, or in an earlier message, select **New task**.

Editing is the fix when the denied message is your latest one and the problem is in that message's text. **Restart from here** doesn't remove anything, because it resends the whole message unchanged.